The `/claude-for-msft-365-install:bootstrap` command begins by telling Claude to work out which of two modes the conversation is in. A user may only want to understand the Claude Office add-in's bootstrap endpoint (the admin-hosted handler that returns per-user JSON), with questions about the response shape, `{{...}}` templates or CORS. Or the user may be building one, in which case Claude is to ask whether the handler is new or existing and whether it is Lambda, Cloud Function, Express, Python or something else, and then move to scaffolding.